Order matters when an administrator wants future Claude Platform workspaces to use the organization's own bucket or encryption key. Add the bucket, or register the key with Anthropic, before demanding it. Otherwise no one can create a workspace that keeps Sealed Safety Data (prompts, responses and model reasoning, encrypted in Anthropic's format). The demand itself is made in **Policy for new workspaces**, the optional organization-wide policy of Enterprise Frontier Safeguards, which is in beta.